**Resumable Messages: response fields, stop reasons and stream events**

Resumable Messages, a beta feature of the Claude API under the header `resumption-2026-10-08`, has its own definitions for response fields, stop reasons and stream events. The resumption token, which a later request sends to continue the turn, arrives only at the end of a response. In a stream, a delta can carry `replayed: true`, which marks repeated output. The `end_turn` and `tool_use` stop reasons each have their own handling steps on a request that enables the feature.